Being approved and being cleared for an open-ended product are not always the same thing. Say your company serves Claude to customers whose end users write open-ended prompts and get open-ended output back, which makes the offering promptable. Your approval may or may not extend to that kind of product. If you can't tell, put the question to your Anthropic account team (or the sales team, if you lack one) and hold off on setup until you have asked. The approval in question is for offering Enterprise Frontier Safeguards (EFS) to customers, a beta feature.